To give Claude access to a second Gmail, Google Calendar, or Google Drive account, start in Customize and open whichever of those three Google services the account is for. The choice to make there is named Add another account. Connecting more than one account in this way is a beta capability for people on Free, Pro, or Max.